**Q: I figured the only way past 96% on Anthropic's coding tests was paying for Claude Fable 5.2. True?**

No. Claude Opus 5.5 got there too once its effort level was raised. The comparison covers 463 of the 478 problems in Anthropic's SWE-bench Pro subset, the ones whose reference solutions also pass with no network access.

- Claude Opus 5.5 at `xhigh`: 96.5% solved, $0.75 USD per solved task.
- Claude Fable 5.2 at `high`, its default on the Messages API: 96.3% solved, $1.39 USD per solved task.

Opus 5.5 was level with the frontier model for a little over half the cost. Scores on this subset are not comparable to the public leaderboard, so treat them as a reason to test higher effort on Opus 5.5 with your own tasks.